**Q: On-Call Kit: what decides whether something wakes me up, and who connects Claude to our pager?**

Anthropic's On-Call Kit has two urgency tiers. A page wakes a human now, and a morning log line waits for the daily summary. The file `ONCALL.md` decides which is which.

Connections are a separate matter. Claude reaches tools such as your metrics source or pager through MCP, the connector protocol it uses for tools. Your Claude org Owner attaches these connections, as described in `TAG-SETUP.md`, so that step needs the Owner's involvement.